**Q: I've built workflow tools before, and my worry is always clobbered state and brittle inputs. What safeguards does the prior-auth-review-skill set around its saved files and missing data?**

The implementation requirements in this skill from Anthropic's anthropics/healthcare repository cover both. Its state lives in waypoint files, `waypoints/assessment.json` and `waypoints/decision.json`, and Claude is told never to overwrite them without asking for confirmation or backing them up. Claude must also check that the waypoint files have the expected structure before proceeding. When optional data is missing, the skill calls for graceful degradation: Claude continues with the available data and notes the limitations. During operations such as MCP queries and data analysis, it shows the user what is happening.